**How should I handle `is below minimum supported version` in the tunnel client's log? I inherited this Claude Enterprise MCP tunnel and don't know its history.**

First work out what kind of tunnel you have, because there are two paths. An Owner can open its page from **Organization settings > Tunnels** in claude.ai. A research preview tunnel shows a **Beta** badge or **Beta token**, or has no **Connect tokens** section.

If it's a research preview tunnel and it runs a release before 3.0.0, follow the **Upgrading from research preview** procedure. In every other situation, upgrade to the latest release.